A mobile game studio runs a Claude coding agent that fixes bugs and opens pull requests. Reviewers keep finding stray test scripts in the diffs, so an engineer wrote a job that deletes files by guessing at their names. It misses some and occasionally removes real ones.

A prompt instruction addresses this more directly. Current Claude models, such as Claude 4.6 and later, sometimes create files as a temporary scratchpad for testing and iteration while coding. To minimize the number left behind, tell Claude to clean up after itself, using Anthropic's sample wording:

```text
If you create any temporary new files, scripts, or helper files for iteration, clean up
these files by removing them at the end of the task.
```

The instruction puts removal at the end of the task. Claude can still use scratch files while it works, which can improve results in agentic coding.